Editing the bucket policy after setup makes Anthropic's checks fail if they find the edit. The same goes for changes to the bucket itself, to its KMS key's policy, or to the IAM roles that give Anthropic access. This restriction covers Amazon S3 buckets used as customer-owned storage for Enterprise Frontier Safeguards, a beta offering, from the moment the bucket and roles have been created. One change remains open to you, which is setting `ReviewExpiryDays`.